**Does Anthropic ship anything ready-made for Office files and PDFs, or is that all on me?**

Anthropic ships it. Claude Managed Agents (beta) offers pre-built skills for common document tasks: PowerPoint, Excel, Word and PDF. A skill is a filesystem-based resource of expertise that the agent loads on demand. You reference the pre-built ones by name (`pptx`, `xlsx`, `docx`, `pdf`) rather than by an ID from the Skills API. This Python example creates an agent that turns PDF contracts into Word summaries:

```python
agent = client.beta.agents.create(
    name="Contract Summarizer",
    model="claude-opus-5-6",
    system="You summarize contracts.",
    skills=[
        {"type": "anthropic", "skill_id": "pdf"},
        {"type": "anthropic", "skill_id": "docx"},
    ]
)
```

The name goes in `skill_id`, with `type` set to `"anthropic"`.